**Q: The mcpdo daemon crashed on me. Have I lost my OAuth logins, and do I need to delete stale files before trying again?**

Your stored OAuth tokens and secrets are unaffected. What a crash of `mcpdod`, the MCP Inspector v2 background daemon, does cost you is every connection it was holding. Stdio servers lose their stdin, which normally ends them.

Manual cleanup is unnecessary. The next `mcpdo` command starts a fresh daemon, and that daemon clears the stale socket, reclaims the lock and writes a new token. It does not bring the old connections back, so you must re-establish each one with `mcpdo connect`.